**What operational slip-ups could cut a customer off from Claude models once they're running with EFS on Bedrock?**

Watch for two, and both put access to the models that Enterprise Frontier Safeguards (EFS) covers at risk on Amazon Bedrock.

The first is silence. If an end customer's Safety Cases (files flagging possible misuse) go unanswered and Anthropic can't reach your platform, that end customer might lose access. To ask for it back, contact your Anthropic account team.

The second is broken storage. When a KMS key or bucket becomes unavailable, you have 24 hours to restore access. Past that point, the end customers who use that bucket and key can lose access, so a shared bucket or key can affect several customers at once.